Priya Raman leads a small mobile team and keeps a dated list of changes to the tools her developers use. A teammate mentioned that the chat area of their coding assistant inside the editor had been redesigned, and Priya wanted to know what had changed and when it was announced.

The change is called New Look. Anthropic's changelog announced on December 7, 2026 that New Look was available in the Claude Code extension for VS Code. It is a redesign of two parts of the extension: the chat panel and the sessions list. The changelog entry is titled "New Look is now available in Claude Code for VS Code." Priya's note for the team can record that date, the name New Look, and those two redesigned areas of the extension.